The sox-testing skill in Anthropic's Finance & Accounting plugin (repository anthropics/knowledge-work-plugins) lists four situations in which it should be used. The first is planning SOX 404 testing on a quarterly or annual basis. The second is pulling a sample for a control, with revenue, P2P (procure-to-pay), ITGC (IT general controls) and close named as areas. The third is building a testing workpaper template, and the fourth is evaluating and classifying a control deficiency.